**Q: I like writing really thorough descriptions for my agents in Claude Code. I always believed there was no cap on that, but now a warning mentions a token limit. Is there one?**

There is. Claude Code has a 15.0k-token limit on agent descriptions, and when they go over it you see:

```
Agent descriptions are over the 15.0k-token limit
```

The limit is counted in tokens, the units of text a model processes, and not in words or characters. Claude Code classes this message as a configuration warning. A related configuration warning is worded `agent descriptions are too long`.